Henrik, a procurement lead at an engineering firm, is comparing Claude plans and has one question from his security team: will add-ons that staff bring in from outside get checked for harmful content, and in which tools does that check work?

The feature he is asking about is skill and plugin scanning, the automatic review of third-party skills and plugins for malicious content at upload or edit. It comes with Enterprise plans. On such a plan it works in three places: Claude, Claude Cowork, and Enterprise plugin marketplaces. Henrik's engineers use Claude and Claude Cowork, and the firm wants an Enterprise plugin marketplace, so an Enterprise plan gives him the check across all three. Organizations with customer-managed encryption keys (CMEK), zero data retention (ZDR), or HIPAA configurations are the exception, since scanning doesn't apply to them.